**Adding managed MCP servers while leaving other sources active**

An administrator of a Claude Code self-hosted environment (public beta, Team and Enterprise plans) may want to provide HTTP or SSE MCP servers from the runner host and still let servers from other sources load. Writing a top-level `mcpServers` field into `settings.json` won't do it, since the settings schema has no such field and the file holds no server definitions. On Claude Code v2.1.259 or later, the non-exclusive route is the managed settings key `managedMcpServers`.